A person who wants Claude to read and change the documents they keep in Google Docs can find a connection for that purpose in the plugins area of the Claude marketplace. Its one-line pitch, "Edit, comment on, and summarize your documents," names three of the jobs it covers. The listing that provides this read-and-edit access is simply titled Google Docs.